# Design note: reusing a CA across MCP tunnel installs

A Claude Enterprise MCP tunnel can have installs in several clusters. When those clusters share one certificate authority (CA), the setup token option is ruled out, and you use one of the two options known as "your own certificates": your own CA, or your own server certificate.

**Clear any setup token first.** A setup token is the Owner's token that lets the setup component add a CA through the beta tunnel certificate API. If the tunnel has one and you are using your own certificates, revoke it and check which CAs the tunnel has before doing the certificate steps.

**Reuse with your own CA.** A CA that you already made for this option can serve again under two conditions: it is active on the tunnel, and setup hasn't refused it. You then skip the two steps that a fresh CA needs, creating it and adding it to the tunnel with an Owner. The remaining work hands `ca.crt` and `ca.key` to the setup component. Replace the block in `values.yaml`:

```yaml
certificates:
  caSecret: tunnel-ca
```

Create the Secret from the directory that holds the two files (namespace `mcp-tunnel` here):

```bash
kubectl -n mcp-tunnel create secret generic tunnel-ca \
  --from-file=ca.crt --from-file=ca.key
```

Cleanup differs by case. For a reused CA, delete your working copy of `ca.key`. For a newly created one, move `ca.key` to your secrets manager.

**Reuse with your own server certificate.** A tunnel has two places for CAs, and each new CA occupies one. If you created a CA for this option earlier and it is active on the tunnel, keep using its `ca.crt`. Don't create another CA or add one to the tunnel; start at issuing the server certificate from the existing CA.